**Q: How do I sanity-check our Claude Enterprise choices before presenting them? Ours don't match the training example.**

Trace each decision back to the rollout objective your organization wrote down. Claude Academy's example company, Pluto, shows how. Its objective is to have every business unit using Claude in daily work by the end of the quarter, measured as weekly active usage in each unit, without a single security escalation from its regulated Payments & Trust function. Each of Pluto's five decisions (Structure & Identity, Access, Governance, Spend, Visibility) ties to that goal.

Differing from Pluto is expected, since it reflects your organization's own characteristics. The test is whether you can trace the difference to your objective. If a decision is hard to explain, give it a second look before sharing it with stakeholders.